A marketer who wants to study a brand's live ads on Facebook and TikTok, identify real competitors, and then start campaigns on Google, TikTok, or Meta can do all three from a chat with Claude through one plugin. The Claude marketplace lists it as AdWhispr Ads, and the listing sums up what it adds to Claude as competitor ad intelligence plus campaign execution.